**MCP Logging: what it does**

MCP Logging is the standardized mechanism in the Model Context Protocol (MCP) for servers to send structured log messages to clients. The client decides how verbose the output is, and it does so for each request separately through the request's `_meta` field. The server replies with notifications, each holding a severity level, an optional logger name, and arbitrary JSON-serializable data. The feature is deprecated as of protocol version `2026-07-28`, and new implementations SHOULD NOT adopt it.